# Review comments on a draft onboarding guide for Claude Code plugins

A teammate drafted a short guide to plugins, the packages of skills, agents, hooks and MCP servers that Claude Code installs as a unit. The review found four lines to correct.

> **Draft:** "Add Claude Marketplace with `/plugin marketplace add`."

This mixes up two things. Claude Marketplace is the website at claude.com/marketplace, used for browsing plugins, connectors, partner products and service partners. A plugin marketplace is a catalog that Claude Code installs plugins from, and the website is not one you add with that command. If the aim is to show readers what Anthropic's official marketplace contains, send them to the **Discover** tab of `/plugin` in a session, or to claude.com/marketplace/plugins.

> **Draft:** "Publish to a marketplace before you test your plugin."

Publishing first is unnecessary. A plugin under development can be loaded straight from its folder with `--plugin-dir`, with no marketplace involved.

> **Draft:** "Plugins give you the same components on claude.ai and in Cowork as in Claude Code."

Only part of this holds. The same plugin format does install on claude.ai and in Cowork, yet those surfaces load a different set of components. The guide should say so plainly.

> **Draft:** "Which plugins you use is entirely up to you."

This overstates the user's freedom where an organization manages Claude Code. With managed settings, an organization is able to allowlist marketplaces or block them, to force-install plugins, and to switch off session-only loading. The sentence should note that such controls may be in place.